In trademark mode, the infringement-triage skill of the ip-legal plugin (Anthropic's claude-for-legal repository) has Claude walk up to three lines of analysis. The confusion test of the relevant circuit is the core. Dilution is added only if the mark is famous, and false advertising is added only if a comparative claim is involved. As with every right the skill covers, the factors are flagged by direction and no conclusion is drawn.